If Claude for Outlook needs to read messages beyond the one on screen, look across the user's calendar, or check when other people are free or busy, its own tools need broader access than the open email or event, which is all they read otherwise. The broader reach covers mail and calendar entries throughout the user's own mailbox and calendar. What unlocks it in this Claude for M365 add-in is Microsoft Graph consent.